The setup form in an internal help-desk tool lets team leads define their own assistants, and the developer wants to validate input lengths before anything is submitted. The form feeds the CreateAgent request of Claude Managed Agents (beta, header `managed-agents-2026-04-01`), which creates the agent object that holds an assistant's configuration.

Two fields are required: `name`, a string of 1 to 256 characters, and `model`. Among the optional fields, `description` holds up to 2048 characters and `system`, the system prompt with the agent's instructions, holds up to 100,000 characters. The form should therefore refuse an empty name, and it can leave the description and instructions blank. A smallest valid body has only the two required fields:

```json
{
  "name": "IT help desk",
  "model": "claude-opus-5-6"
}
```

A long procedures manual belongs in `system` if it fits within 100,000 characters, since `description` stops at 2048.